Customer reports and manual log checks used to be the ways that production issues came to light at etoro, the multi-asset social trading and investing platform. Monitoring changed once the company deployed its own agents. As Anthropic's customer case study on etoro tells it, the logs and each release are now watched by agents, and the majority of the problems they find get fixed within hours. These are etoro's internal agents, each with Claude Code at its center.